**I'm new to the Claude Agent SDK in Python. Once I have my options, how do I actually ask the agent something and get its messages back?**

Open the client as an async context manager, send the prompt, then loop over the response. The Claude Cookbook tutorial "The chief of staff agent" (September 12, 2025) follows this pattern in a notebook:

```python
from claude_agent_sdk import ClaudeAgentOptions, ClaudeSDKClient

MODEL = "claude-opus-5-5"
messages = []
async with ClaudeSDKClient(
    options=ClaudeAgentOptions(
        model=MODEL,
        cwd="chief_of_staff_agent",
        setting_sources=["project"],
    )
) as agent:
    await agent.query("What's our current runway?")
    async for msg in agent.receive_response():
        messages.append(msg)
```

`agent.query` submits the question, and `agent.receive_response()` yields each message so you can process it as it arrives and collect it for later display. Here `cwd` points to the subdirectory that holds the agent's CLAUDE.md context file.